Workers, Durable Objects and the Agents SDK are three of the six topics that one Claude marketplace plugin covers with its Skills. The other three are MCP servers, the Wrangler CLI and web performance. All six come under the heading of Skills for the Cloudflare developer platform, and the plugin that supplies them is called Cloudflare.